The `id` field in Claude Code's `claude plugin list --json` output is a string whose suffix shows where the plugin came from:

- `name@marketplace` for marketplace installs
- `name@inline` for session-only plugins, which `--plugin-dir` or `--plugin-url` loads
- `name@skills-dir` for skills-directory plugins
- `name@synced` for plugins synced from claude.ai
- `name@builtin` for plugins built into Claude Code

It is one of the four fields that every object in the array has.

```bash
claude plugin list --json
```